Nine major categories organize the tools that Claude Code gains for working with a live Grafana instance. Dashboards, Datasources, Prometheus and Loki make up four of them, and the other five are Alerting, Incidents, OnCall, Navigation and Annotations. This set of nine belongs to Grafana (self-hosted), the Claude marketplace plugin built on the official Grafana MCP server.